Members of an amateur astronomy club ask an agent to book exposures on a remote telescope. Each exposure lasts several minutes, and during that time questions such as "what else is visible tonight?" get no reply until the image comes back.

Async tools in Claude Managed Agents are meant for this symptom. Managed Agents is in beta and uses the header `managed-agents-2026-04-01`. With async tools on, the agent makes its tool calls from short scripts that it writes, and it can carry on with other work and respond to messages while those calls run.

The developer sets `async_tools` to `{"type": "enabled"}` when creating the session, using an agent whose model supports the feature. The club's client then answers each tool call as that call's event arrives on the stream. The setting can add runtime and token costs.